Google Cloud credentials, such as Application Default Credentials, serve for both Claude offerings on Google Cloud, but permission is granted per offering through separate IAM roles. Agent Platform IAM roles give access to Claude Models on Google Cloud (Google managed). For Claude Models on Google Cloud (Anthropic managed), the roles to grant are these:

```text
roles/claude.admin
roles/claude.user
roles/claude.viewer
```